**Specifying output formats in a Claude AI policy request**

Claude can be told which file formats an AI policy should come in. The example prompt in Claude Academy's "Generate an AI policy" use case ends by asking for "a comprehensive policy document (Word) and a simpler version for our website (md)," where md means Markdown. It also asks that the documents be professional and board-ready, with sophisticated formatting.